**`client.messages.create` in a tool loop with thinking (Python SDK)**

`client.messages.create` sends one Claude API request, and a tool loop calls it repeatedly. Each response is stored whole, thinking blocks included. The loop exits once `stop_reason` is not `"tool_use"`; otherwise all tool results go back in one user message. Here `client` is `anthropic.Anthropic()`, `get_record` is a tool definition and `RECORDS` is a dictionary of records.

```python
while True:
    response = client.messages.create(
        model="claude-opus-5-6",
        max_tokens=16000,
        thinking={"type": "adaptive", "display": "summarized"},
        tools=[get_record],
        messages=messages,
    )
    messages.append({"role": "assistant", "content": response.content})
    if response.stop_reason != "tool_use":
        break
    results = [
        {
            "type": "tool_result",
            "tool_use_id": block.id,
            "content": RECORDS.get(str(block.input["id"]), "Not found"),
        }
        for block in response.content
        if block.type == "tool_use"
    ]
    messages.append({"role": "user", "content": results})
```